An endpoint administrator has written a list of approved SSH hosts for Claude Desktop and now has to decide where to put it. His company delivers some configuration as server-managed settings and some on the laptops themselves.

The list goes in `sshHostAllowlist`, a managed-only key that limits the hosts a Desktop SSH session can connect to:

```json
{
  "sshHostAllowlist": ["*.devboxes.example.com"]
}
```

Placement depends on how settings arrive. Because his organization uses server-managed settings, he should set the same list in two places: in the server-managed settings and on each computer. In an organization without server-managed settings, Desktop takes the key from one managed source by default.

Policy helpers need extra care. Desktop doesn't read `sshHostAllowlist` from a policy helper, so if he uses one, the key has to be written in the policy or file that names the helper.